Luca skippers charter yachts and spends the season moving between ports in Italy, Croatia, Montenegro, Greece and Malta. He writes itineraries and guest briefings with an AI assistant, and he has been saving drafts before each crossing because he is unsure which countries it serves.

All five are places where Claude can be accessed. Claude's supported locations in Southern Europe are Albania, Andorra, Bosnia and Herzegovina, Croatia, Greece, Italy, Malta, Montenegro, North Macedonia, Portugal, the Republic of Cyprus, San Marino, Serbia, Slovenia, Spain and Vatican City. When he checks a new port's country in the Claude Help Center article "Where can I access Claude?", one detail helps: Cyprus appears as "Republic of Cyprus", among the names near R, so scanning only the C entries would miss it.